**Where does the Claude Code base action put its run logs, and in what format?**

The Claude Code base action in anthropics/claude-code-action writes its execution logs as JSON to this path:

```
/tmp/claude-execution-output.json
```

The base action's CLAUDE.md lists a JSON streaming output format for execution logs among its key design patterns, and it gives the file location among its important technical details. If you want to inspect the execution log after the action has run Claude Code in a GitHub workflow, look for `/tmp/claude-execution-output.json` and read its contents as JSON.